**`oidc.extra_auth_params` for Google Workspace refresh tokens**

`oidc.extra_auth_params` is one of two Claude apps gateway settings that obtain refresh tokens from Google Workspace. Refresh tokens let the gateway renew a Claude Code developer's session silently. The gateway requests the `offline_access` scope by default to get one, but Google ignores that scope. Set both of these instead:

* `oidc.scopes: [openid, profile, email]`
* `oidc.extra_auth_params: { access_type: offline, prompt: consent }`